**The "until plateau" rule**

"Until plateau" is the recommended stopping rule in the `/claude-api hillclimb` workflow for iterating on a Claude app against a fixed eval. It ends the loop and reports under either of two conditions. The first is that the target metric improves by less than a threshold, delta, for K consecutive rounds. The second is that a guardrail metric, a recorded metric that must not get worse, regresses outside noise. K should be at least 3, since two flat rounds are too few to call a plateau.